**My session's usage jumped after the agent kicked off a workflow, but the `workflow_run` events show no numbers. Where did the spend go?**

Into the run's threads. In Claude Managed Agents (beta), every model request a dynamic workflow run makes is counted in the session's usage and against the session's budget, which explains the jump.

Run events never carry usage figures, so they can't break it down. Each thread belonging to the run reports its own `usage`, and that's where a run's figures come from. You can list the session's threads with `GET /v1/sessions/{sid}/threads` (`client.beta.sessions.threads.list(session_id)` in the SDK) and add up the `usage` of the threads that the run created.